Why does adding a single login for Claude's Slack setup produce two rows? A developer at a car rental company sees this in a change viewer and starts writing a filter to drop the "duplicate".

The rows are different Claude Tag events in the Activity Feed. Adding or deleting a Bundle credential, or changing its hosts, records a credential event and also a rule event. A proxy rule is either a domain entry or the hosts and paths that get a Bundle credential, and it has three events:

- `ccr_agent_proxy_rule_created`: a domain entry or a credential is added.
- `ccr_agent_proxy_rule_updated`: a domain entry changes, or a credential's hosts or paths change.
- `ccr_agent_proxy_rule_deleted`: a domain entry or a credential is deleted.

The viewer can group each pair into one row. Hiding all rule events would hide domain entry changes too. The Claude Tag API is in beta, for Claude Enterprise organizations only.